Which Anthropic organization should an AWS account be attached to? An engineer at a brewery-management app considers picking any for now and correcting it later.

In the Amazon Bedrock setup for zero data retention (ZDR) for end customers, you can't unlink an AWS account yourself, so decide first. Use the organization on the Claude API that holds your user profiles, whose IDs you send on requests to attribute them to end customers. If those profiles are on Claude Platform on AWS, ask the Anthropic account team how to get ZDR.

A company that uses Claude only through Amazon Bedrock might have no Anthropic organization at all. In that case, the admin creates a free account in the [Verification Portal](https://portal.anthropic.com) before access is requested and selects **Company or organization**. The user profiles are created in that organization later.